A real estate assistant sends Claude listing photos, PDF brochures, a set of search tools and a running chat history. Its developer believes only the plain instructions can be reused cheaply, so she wrote code that replaces photos with short text descriptions after the first turn.

Prompt caching in the Claude Messages API covers most blocks in a request, so the originals can stay. Cacheable elements include tool definitions in the `tools` array, content blocks in the `system` array, and text blocks in `messages.content` for both user and assistant turns. Images and documents qualify in user turns, and tool use and tool result blocks qualify in both user and assistant turns. Each can be cached automatically, through a single top-level `cache_control` field on the request, or explicitly, by placing `cache_control` on the individual block.